Migration from the Zoom Video SDK UI Toolkit to the raw Zoom Video SDK is one route the Zoom plugin's pre-built video UI guide offers when the toolkit's ready-made interface does not allow enough customization. The existing JWT generation stays, and so does the session/token architecture. What changes is the interface: custom UI replaces the UI Toolkit. For the migration guide itself, the Zoom plugin points to its zoom-video-sdk skill. The plugin is in Anthropic's knowledge-work-plugins repository.